An unavailable bucket in Enterprise Frontier Safeguards (EFS) on Claude Models on Google Cloud (Google managed) leads to refused requests and possible data loss. EFS is in beta and writes retained prompts and responses to the platform's Cloud Storage bucket. Restore access and tell your account team right away. After a grace period of up to 24 hours, requests from end customers who use that bucket are refused on the models that EFS covers. Records that can't be written within 72 hours are lost.